**Q: I always send `x-api-key` with Claude API calls, so I figured it's mandatory when fetching a Claude-generated file from the Compliance API too. Which headers does that endpoint actually define?**

The Compliance API endpoint that downloads a Claude-generated file, `GET /v1/compliance/apps/chats/generated-files/{claude_gen_file_id}/content`, lists two headers. The first is `anthropic-version`, a string. The second is `x-api-key`, also a string, and it is marked optional, so your assumption doesn't hold for this endpoint.

Anthropic's curl example for the call leaves `x-api-key` out entirely. It sends `anthropic-version: 2026-10-21` along with `Authorization: Bearer $ANTHROPIC_COMPLIANCE_API_KEY`, where the environment variable holds the Compliance API key.